**Weak and strong Claude Cowork prompts compared: documents and meeting prep**

A prompt that omits context leaves Claude Cowork guessing, according to Anthropic's Claude Cowork Product Guide, which advises supplying the needed context up front. Two of the guide's illustrative pairs show the difference.

| Task | Less effective | What the effective version adds |
|---|---|---|
| Document creation | "Draft a board update." | A template for structure, a metrics sheet, past weekly updates for tone and recent context, and a length limit |
| Calendar and meeting prep | "Help me get ready for tomorrow." | Notes from prior calls, open feedback items, Slack threads, and a defined one-page brief |

The effective meeting prep prompt in full is: "I have a 10am with the Acme Corp team tomorrow. Pull the meeting notes from our last two calls (in /Customers/Acme), the open feedback items tagged 'Acme' in the feedback hub, and any Slack threads from #acme-account in the past month. Give me a one-page brief: where we left off, what they're likely to ask, what I should push on."

Each stronger prompt does two jobs. It points Claude Cowork to specific material to read, and it describes the deliverable. The board update request, for instance, ends with "One page, no jargon."

For the deliverable, the guide lists four things worth stating:

- **Format:** markdown, docx, xlsx or pdf.
- **Length:** one page, three bullets or a full brief.
- **Audience:** your manager, an exec or your team.
- **Tone.**